A site reliability engineer is choosing timeouts for the machines that run her team's Claude Code sessions. She needs to know how long to wait before killing a machine at shutdown, and how patient the health check should be with one that has just started.

Claude Code 2.1.345 changed the self-hosted runner in ways that set both numbers.

With `--push-outcome-on-release`, a slow push can hold its session for up to 15 minutes. The changelog says to give a runner at least 110 seconds to stop, so her shutdown period should be no shorter than that.

On-demand runners keep trying to register, and the `/healthz` endpoint doesn't answer while they do. A liveness probe, the check that decides whether a runner is alive, would get no reply during that time. It should be given two minutes or more.